The corporate-legal plugin's `cold-start-interview` skill, in Anthropic's claude-for-legal repository, tells Claude to build a fresh professional profile from two inputs only: the user's typed answers and documents the user explicitly shares. Personal Claude history, unrelated conversations, prior sessions, user memory and the home-directory CLAUDE.md are not to be used. When something relevant shows up in the current conversation, for example a company the user mentioned earlier, Claude is instructed to ask before using it.